With a Streamable HTTP endpoint such as `https://mcp.linear.app/mcp` in hand, you can declare that MCP (Model Context Protocol) server on a Claude Managed Agents agent. Put the endpoint in `url`, choose a unique `name`, and set `type` to `"url"`. None of the three is optional:

```json
{ "type": "url", "name": "linear", "url": "https://mcp.linear.app/mcp" }
```

That object goes in `mcp_servers`. To grant access to the server's tools, add an entry to `tools` that repeats the chosen name. The entry is an `mcp_toolset`, and the name goes in `mcp_server_name`:

```json
{ "type": "mcp_toolset", "mcp_server_name": "linear" }
```